A developer who wants to know how a Managed Agents agent's configuration measures up against Anthropic's published security guide can run that check from Claude Code without altering the agent. Version 2.1.304, dated October 19, 2026, introduced a comparison that looks at the agent's settings and makes no changes. It is run through the `/claude-api` skill by typing `/claude-api managed-agents-secure`.